**February 7 and March 2, 2026: Zoom's token dates for SDK apps**

March 2, 2026 is the date from which apps using the Zoom Meeting SDK for Web cannot enter external meetings without a valid OBF token (App Privilege Token) or a user's ZAK token. An earlier step applies from February 7, 2026: supplying an OBF token is conditional at that stage, but any that is supplied has to be unexpired and well formed. The Zoom plugin in Anthropic's knowledge-work-plugins repository sets out both dates in its error-code reference, in the table titled "OBF Token Timeline".